**I've built plenty of bull/base/bear tables over the years. Am I right that the Market Researcher's competitive-analysis skill uses the same three cases and attaches a probability to each?**

Yes. The scenario analysis table template in the competitive-analysis skill of the Market Researcher agent plugin, in Anthropic's GitHub repository anthropics/financial-services, has three rows: Bull, Base and Bear. Each row carries a probability as a percentage, a valuation in billions of dollars, and key assumptions that should be specific and quantified. The template appears in the skill's `references/schemas.md` file as follows:

```
| Scenario | Probability | Valuation | Key Assumptions |
|---|---|---|---|
| Bull | XX% | $XXB | [Specific, quantified] |
| Base | XX% | $XXB | [Specific, quantified] |
| Bear | XX% | $XXB | [Specific, quantified] |
```